**Q: Which Anthropic Python SDK methods set up and manage a memory store, and what endpoints do they hit? I want to match them against my request logs.**

Look at the beta resource `client.beta.memory_stores`. Creating a store with `create(**params)` shows up as POST /v1/memory_stores. Reading one with `retrieve(memory_store_id)` is GET /v1/memory_stores/{memory_store_id}. Changing one with `update(memory_store_id, **params)` is POST /v1/memory_stores/{memory_store_id}. These three methods each return a `BetaManagedAgentsMemoryStore`. Listing stores with `list(**params)` is GET /v1/memory_stores and returns `SyncPageCursor[BetaManagedAgentsMemoryStore]`. In your logs, a POST with a store ID as the last path segment is an update, and a POST with no ID is a create.

```python
# client is your Anthropic Python SDK client
store = client.beta.memory_stores.create(**params)
store = client.beta.memory_stores.retrieve(memory_store_id)
store = client.beta.memory_stores.update(memory_store_id, **params)
stores = client.beta.memory_stores.list(**params)
```